Someone who has worked through the guided demo and the breakouts of Anthropic's Agent SDK workshop (repository anthropics/agent-sdk-workshop) has already met the ideas needed to extend the repo. The follow-on material reuses familiar patterns and puts them to work on the participant's own components instead of introducing fresh concepts. That follow-on material is the set of recipes stored in the repository's `extend/` directory.